An MCP server that cannot finish a client's request without more information needs a way to say what it lacks and to hand over state that it wants returned later. The Model Context Protocol proposal SEP-2322 (Multi Round-Trip Requests, Final, created 2026-02-03) gives it one object for both jobs. The server's own requests go in an optional map, `inputRequests?: InputRequests`, which the client completes before retrying. The state goes in an optional string, `requestState?: string`, which comes back with the retry. That object, an extension of `Result`, is named `InputRequiredResult`.

```typescript
export interface InputRequiredResult extends Result {
  inputRequests?: InputRequests;
  requestState?: string;
}
```